**What `withOptions()` changes and what it leaves alone**

`withOptions()` is available on any client or service in the Anthropic Java SDK. It takes a lambda that edits an options builder, and it returns a version with the modified configuration for temporary use. The connection and thread pools are reused, and the object you called it on is unaffected.

```java
AnthropicClient clientWithOptions = client.withOptions(optionsBuilder -> {
    optionsBuilder.baseUrl("https://example.com");
    optionsBuilder.maxRetries(42);
});
```

After this call, `client` still has the base URL and retry setting it had before.